**Our policy mod returns `{ refuse }`, which only drops the mod's code. So why did people's MCP servers vanish after updating Claude Code?**

The meaning of `refuse` differs by version. Before v2.1.326, returning `{ refuse }` from a `plugin.register` hook (the event fired when another mod is about to load) left out only the hooks module. On v2.1.326 or later, it keeps the whole plugin out, including its MCP servers and the hooks in its `hooks/hooks.json`.

Update a policy mod written for an earlier version by adding this first line ahead of each refusal that should stop only the mod:

```javascript
if (e.provides) return next({ ...e, provides: { ...e.provides, modules: [] } })
return { refuse: 'your reason' }
```

Newer versions take the first line, and older ones fall through to the refusal.